An IT administrator at a logistics firm is taking an inventory of her organization's Claude Tag setup. She wants a script to list which add-ons sit inside one particular group, without changing anything.

Anthropic's beta organization API for Claude Tag has an endpoint for this, called Get Bundle Plugins. A Bundle holds Plugins, and this endpoint returns the identifiers of the Plugins that a given Bundle holds. She sends a GET request with the Bundle's ID in place of `{bundle_id}`:

```
GET /v1/organizations/claude_tag/bundles/{bundle_id}/plugins
```

The HTTP method matters here. The same path also accepts POST, but that is the Update Bundle Plugins endpoint, which replaces the Plugins a Bundle holds. For an inventory, her script uses GET.